# Troubleshooting language servers in Claude Code plugins

These entries concern a language server configured under `lspServers` in a Claude Code plugin. All three timeout fields take a positive integer in milliseconds.

**Claude Code keeps waiting for a server that has not initialized.** With `startupTimeout` unset, there is no limit: Claude Code waits until the server answers the initialize request. Set the field to impose one.

**The server is stopped during startup.** A configured `startupTimeout` was exceeded, and Claude Code stops a server that passes it. Raise the value, or remove the field to wait without a limit. Whether the server restarts afterward depends on `restartOnCrash`.

**A request fails after one minute.** `requestTimeout` defaults to `60000`, so a request the server never answers fails after 60 seconds. Increase it if the server needs longer. The field requires Claude Code v2.1.288 or later.

**The server process is terminated while shutting down.** `shutdownTimeout` is how long Claude Code allows for a graceful shutdown before it terminates the process. On v2.1.333 or later, the default is `60000`.

**A crashing server keeps coming back.** `restartOnCrash` is `true` by default. Set it to `false` to leave a crashed server stopped, keeping in mind that the same field governs restarts after a startup timeout. To allow restarts but cap them, set `maxRestarts`, the number of attempts before giving up, to zero or more.

**Setting `transport` to `socket` does not move the server off stdio.** The field accepts `stdio`, the default, or `socket`. Claude Code nevertheless runs every server over stdio, so the stdout protocol rules bind all servers.

This config limits startup to 30 seconds and restarts to three attempts:

```json
{
  "lspServers": {
    "go": {
      "command": "gopls",
      "args": ["serve"],
      "extensionToLanguage": { ".go": "go" },
      "startupTimeout": 30000,
      "maxRestarts": 3
    }
  }
}
```